A user who says "extract brand voice", "create a style guide" or "generate brand guidelines" is asking for source materials to be turned into brand voice guidelines. Of the three skills that come with the Brand Voice plugin, listed in the Claude marketplace on claude.com, the one meant to handle requests of this kind is guideline-generation.